Coaching colleagues on Claude Cowork calls for a picture of what fluent use looks like. Claude Academy supplies that picture as four named behaviors, each beginning with the same letter: Delegation, Description, Discernment, and Diligence. Together they are called the 4 Ds, or the AI Fluency behaviors, and rollout teams can read the framework as part of training their organization.